**Q: I figured a scheduled task in Claude Cowork could reach my local folder even with my laptop asleep. True?**

No. For a scheduled task to use a folder on your computer, the computer has to be on and awake, and the Claude desktop app has to be open. That is what lets Claude access the folder. Suppose you have scheduled an outside counsel spend review for the 1st of each month at 8am, and it writes a variance table and talking points to per-firm subfolders on your machine. At that time the machine needs to be running, not asleep, with the Claude desktop app open.